Someone who is talking with Claude and wants to operate their Sonos speakers can do so without leaving the conversation. Starting music, grouping rooms, checking what is playing and changing the volume are all described as things a user can do directly from Claude. The plugin that offers this control is named Sonos, and its Claude marketplace page is at claude.com/marketplace/plugins/sonos-mcp.